**Q: What are my options for closing a reconciliation gap in TRES Finance from Claude Code?**

There are two, both handled by the `tres-recon-gaps` skill in the TRES Finance plugin for Claude Code. A reconciliation gap is the difference between the balance the ledger calculates and the on-chain balance. The first option is a one-time plug, which the skill creates with the `createPlug` GraphQL mutation. The second is an auto gap-fill rule, created with the `createReconciliationGapFillRule` mutation, which takes an interval of `DAILY`, `WEEKLY` or `MONTHLY`. In the skill's dashboard, the two choices appear on every gap row as the Plug and Auto-fill buttons.